**Decision guide: Claude Code 2.1.359 additions for Bedrock, Vertex AI, Foundry and gateways**

Teams that run Claude Code through a cloud provider or an LLM gateway gained several features in the January 5, 2027 release, 2.1.359. The conditions differ, so match your need to its entry.

*You also use Claude Desktop.* The release brought `/desktop` and `claude --desktop` to Amazon Bedrock, Google Cloud, Microsoft Foundry and LLM gateways, where Claude Desktop on the same computer uses the same provider account. On those four platforms it also brought over the connectors your organization set up in Claude Desktop, when both apps use the same provider account.

*Your admins publish instructions and MCP servers.* Organizations with their own model provider, one that a terminal can use, received their admin console instructions and MCP servers in terminal Claude Code. A new warning appears when Claude Code can't see your Enterprise Admin Console sign-in, for example with a locked Keychain, and uses your own login or API key.

*You want charts.* Charts were added to the terminal and VS Code on Bedrock and Vertex AI, and to WSL terminals. MCP server authors got `_meta["anthropic/chart"]` on text blocks, which carries data for Claude to chart while keeping it out of the tool's output.

*You are choosing an effort level.* The cost of each `/effort` level was added on Bedrock, Vertex AI, Foundry and gateways. Changing effort with Shift+Up/Down was extended to sessions behind a gateway, with Opus 5.5, Sonnet 5.5, Haiku 5.5, Fable 5.1 and later versions of each.